**Auto mode tool permissions and `authorization_token` in Managed Agents (C# SDK 12.47.0)**

Auto mode tool permissions for Managed Agents were added to the Anthropic C# SDK in version 12.47.0 (2026-09-10). The same version changed when `authorization_token` is needed: a Managed Agents session could now mount a public GitHub repository without one. That token-free mounting was stated for public repositories only.